"A change measured on an eval that cannot see its chains has not been measured." That reasoning explains why an agent about to fold a subagent must halt and report whenever the change touches a chain or a break lacking an eval task. Missing chain tasks are added first, and holes in the break map are the person's call. Anthropic's single-agent-loop-kit puts this check in its fold step, using the "Break map" in `PLAN.md`.